**Q: If Claude Tag is first responder on our alerts, it'll be merging its own fixes while I sleep, won't it?**

Not in the on-call setups described in Anthropic's "The Claude Tag guide for startups." In those setups a person reviews each fix before it merges. Claude reads each item as it lands in the Slack channel, investigates the codebase and the tools it has access to, and shares what it found. When the fix is contained, Claude opens a draft pull request. Otherwise it routes the issue to the right person with the investigation attached. According to the guide, only genuinely new problems need someone to start the investigation themselves.